Attached skills and repository skills enter Claude Managed Agents (beta) at different levels. Attached skills are part of the agent definition, declared in the `skills` array passed to `client.beta.agents.create()`. Repository skills arrive per session, from a GitHub repository mounted as a `github_repository` resource, which only cloud sandboxes support. One session can draw on both kinds. This Python call covers the attached side:

```python
agent = client.beta.agents.create(
    name="Financial Agent",
    model="claude-opus-5-6",
    system="You are a financial analysis agent.",
    skills=[
        {"type": "anthropic", "skill_id": "xlsx"},
    ]
)
```